User is one of three roles in Claude for Government, alongside Owner and Primary Owner. It means you can use Claude but do not administer anything. Managing an organization's users, seats, and settings belongs to the owner roles. Sending messages to Claude still requires a seat tier, which is shown in its own field on the Account tab and which an organization's owner can assign.